From 92% of support tickets resolved correctly to 97%: Claude Opus 5 made that jump with the model held fixed and only the system prompts edited. The gain carries a 95% confidence interval of 3 to 8 points. Cost per ticket dropped 14% at the same time, computed from unrounded means; the rounded figures of 3.43 and 2.93 US cents give 14.6%. The edit was a prompt audit, which removed patterns left over from Claude Opus 4.8, in Anthropic's 44-ticket support-desk evaluation of August 2026.